Edits to the tunnel proxy's settings are made on the host, in `./config/mcp-proxy.yaml`. For MCP tunnels on Claude Platform, which are in research preview, the quickstart's Compose file hands that file to the proxy as a read-only volume, `./config/mcp-proxy.yaml:/etc/mcp-gateway/config.yaml:ro`. The container receiving it runs `us-docker.pkg.dev/anthropic-public-registry/images/mcp-proxy`, referenced by a sha256 digest instead of a tag. Inside that `mcp-proxy` container, the configuration is found at `/etc/mcp-gateway/config.yaml`.